**Common Room `Me` object: what profile fields come back?**

The `Me` object stands for the currently authenticated Common Room user, and its user profile holds five kinds of information, as described in the Common Room plugin's `Me` context guide:

- The login identifier, which is an email or a username.
- The full name and the display name.
- The job title and role.
- The user's Persona in Common Room, for example AE, SDR, CSM or Manager.
- All linked profiles, for example a Salesforce user ID or a LinkedIn handle.

The Persona values and the linked profiles named here are examples the guide gives, so they should not be read as complete lists.